Asked by leadership how many staff actually use Claude, an HR coordinator at a 40-person agency adds up the active users shown for each product and arrives at a figure higher than the whole staff.

Adding products together counts some people more than once. In a Claude Team organization, reports can list Chat, Cowork, and Chat and Cowork unified, the last being the line for the new unified Claude experience that merges chat and Cowork. One person can be active in more than one of them. For the number of people, the coordinator should take the overall active users count and leave the per-product figures unsummed. Spend, tokens, and messages follow the opposite rule: for those, Chat and Cowork unified does get added to Chat and Cowork.